More literal instruction following in Claude Sonnet 5 includes a specific restraint: the model does not infer requests that a prompt never made. What developers gain from this is precision. Claude Sonnet 5 generally performs better in three kinds of work as a result: structured extraction, pipelines in which predictable behavior is wanted, and API use cases built on carefully tuned prompts. Because unstated wishes are not inferred, anything the developer wants done belongs in the prompt text itself.